Two sister companies in a food-distribution group both want to apply to Anthropic, and their shared developer can't tell whether they follow the same steps. One answers retailers through a vendor's Claude-based customer support tool, and that vendor asked it to apply. The other got no such request.

The deciding question is whether a vendor asked. A company that uses Claude inside a software vendor's product, such as a support tool or coding assistant, applies from the vendor's link when that vendor asked it to apply for zero data retention or Enterprise Frontier Safeguards (EFS, in beta). The first company takes this route. The second follows "Apply for Enterprise Frontier Safeguards" instead.

The vendor's link opens the Verification Portal, Anthropic's site for applying to programs. There, the vendor is called a "platform" or "partner".